**Code review: an invite step added to a Python onboarding script**

The script under review uses the Anthropic Python SDK to call the Admin API, which manages an organization's members, workspaces, invites and API keys. It targets a Claude Console organization and runs with the author's personal key, scoped to the organization.

```python
client = anthropic.Anthropic()

organization = client.organization.retrieve()
print(f"id: {organization.id}")
print(f"name: {organization.name}")

invite = client.organization.invites.create(email="user@example.com", role="developer")
```

**On the first call.** `client.organization.retrieve()` reaches the organization info endpoint, and the returned object has `id` and `name`, so the log shows which organization the script is about to change.

**On the credential.** A personal key or service account key scoped to the organization is one of three credentials the Admin API accepts. The other two are a Console Admin API key and an access token with the `org:admin` scope. The personal key goes in `x-api-key` or `authorization: Bearer`, and it has the permissions of its linked account.

**On the invite (blocking).** Inviting a member is a sensitive action, and by default a Claude Console organization accepts only an `org:admin` access token for those. The service-account, federation-issuer and federation-rule endpoints also accept only that token. The default client reads an Admin API key from `ANTHROPIC_API_KEY` or an access token from `ANTHROPIC_AUTH_TOKEN`, so the code can stay. Set `ANTHROPIC_AUTH_TOKEN` and unset `ANTHROPIC_API_KEY`, because the key is sent when both are set.

**On the planned Go port.** The Python entry point `client.organization` is spelled `client.Organization` in Go and C#, `client.organization()` in Java and Rust, and `$client->organization` in PHP. For one-off work, the `ant` CLI offers the endpoints under `ant organization`.